A sales operations analyst keeps fixing the same misunderstanding about a metric, once per chat, and her colleagues never benefit from the fix. The Claude marketplace listing for the WisdomAI plugin describes a process aimed at this. According to the listing, WisdomAI proactively identifies where it lacked sufficient context. It then routes proposed changes through expert review and versioning, so a change passes before an expert and is kept as a version. The stated result is that corrections "become governed organizational knowledge rather than one-time fixes buried in individual conversations." By the listing's account, the analyst's correction would become part of what the organization holds, beyond the single conversation where she first made it.